Model choice, effort level and thinking setting are varied jointly, not one at a time, during a measured search for lower latency on a Claude API workload. That sweep begins only after caching has been measured. If the sweep pairs one model with two effort levels under the same thinking setting, it has produced two distinct entries to compare on the eval. Each such entry, a specific model with a specific effort level and a specific thinking setting, is called a configuration.